# File transfers for Claude connectors

A connector is a remote MCP server that Claude connects to so that it can call the server's tools. File transfers let those tools exchange files with Claude in two directions. In an upload, a tool receives a user's file from Claude, as when someone asks Claude to save a PDF to a folder in your product. In a download, a tool returns a file to Claude, as when someone asks for an export from your product.

The feature is meant for developers whose remote MCP server already works as a connector in Claude. It relies on an experimental MCP extension, File Uploads and Downloads, identified as `io.modelcontextprotocol/files`. Expect breaking changes to that extension.

Two conditions outside your code affect whether any file moves.

**The connector must be linked to its listing.** Claude transfers files for connectors that people add from the Connectors Directory, and the address that they connect to has to match an address on the listing exactly. Adding the server by URL creates no link. With an unlinked connector, Claude sends no files and removes any files from tool results, and the server receives no error.

**The file hosts must be approved.** Anthropic approves the hosts that store a connector's files. Every connector needs at least one approved host, including a connector that passes all of its files through its MCP server. Claude can also get files from the MCP server's own host, and it can send files there with `include` credentials. A URL on any other host is refused. Claude also refuses a URL on an IP address, or on another company's storage or CDN host that all of that company's customers share.